# Code review: wrong IDs passed to nested beta services in the Anthropic Go SDK

A pull request against a Go program that uses anthropic-sdk-go contained these three calls:

```go
validation, err := client.Beta.Vaults.Credentials.MCPOAuthValidate(ctx, vaultID, credentialID, validateParams)
mem, err := client.Beta.MemoryStores.Memories.Get(ctx, memoryStoreID, memParams)
ver, err := client.Beta.MemoryStores.MemoryVersions.Get(ctx, memoryStoreID, verParams)
```

**Line 1: one argument too many.** The author copied both placeholders from POST /v1/vaults/{vault_id}/credentials/{credential_id}/mcp_oauth_validate. The beta method `MCPOAuthValidate`, which runs the MCP OAuth validation for a credential, accepts only the `credentialID` string and an `anthropic.BetaVaultCredentialMCPOAuthValidateParams`. It returns `*anthropic.BetaManagedAgentsCredentialValidation`. The credential methods `Get`, `Update`, `Delete` and `Archive` have the same shape. Only `New` and `List` put `vaultID` in the string position.

**Line 2: the parent ID in the child's place.** This compiles, because both IDs are strings, but it is wrong. In `client.Beta.MemoryStores.Memories`, `memoryStoreID` belongs to `New` and `List`, which call POST and GET on /v1/memory_stores/{memory_store_id}/memories. `Get`, `Update` and `Delete` expect the `memoryID` followed by a params struct.

**Line 3: the same slip.** `client.Beta.MemoryStores.MemoryVersions` has `Get`, `List` and `Redact`. `List` takes the `memoryStoreID`, while `Get` takes the `memoryVersionID` and requests GET /v1/memory_stores/{memory_store_id}/memory_versions/{memory_version_id}.

Requested change:

```go
validation, err := client.Beta.Vaults.Credentials.MCPOAuthValidate(ctx, credentialID, validateParams)
mem, err := client.Beta.MemoryStores.Memories.Get(ctx, memoryID, memParams)
ver, err := client.Beta.MemoryStores.MemoryVersions.Get(ctx, memoryVersionID, verParams)
```

Here `memParams` is an `anthropic.BetaMemoryStoreMemoryGetParams` and `verParams` is an `anthropic.BetaMemoryStoreMemoryVersionGetParams`.